**Deciding whether a change to the Anthropic Python SDK is breaking**

Unchanged signatures do not prove that a change to the anthropic-sdk-python repository is safe: if the code acts differently when it runs, however subtly, the change counts as breaking. The reverse case is treated lightly, since a difference visible only to a type checker is not considered a break. The repository's CLAUDE.md sums up this test by calling runtime behaviour the contract.